**Q: What's the most useful thing I can give the grant-rfp-writer skill before it drafts a proposal, and where does it look for it?**

Give it your past applications and proposals, both the ones you won and the ones you lost. The grant-rfp-writer skill in Anthropic's Small Business plugin treats them as the single most valuable input to every future draft. It tells Claude to gather them from Drive, M365 or uploads. A condition applies to that search: the store must be confirmed as the organization's own, and it is searched by the organization's name. That rule follows a shared file in the plugin, which the skill's reference file cites as `../../../shared/tenant-scope.md`.